The general counsel of a kitchen appliance maker has two problems on his desk: a possible patent fight over a blender, and a distributor's lawsuit heading toward summary judgment. He wants a table for each showing what must be proven. The `/claim-chart` skill in Anthropic's claude-for-legal repository covers both, and it tells Claude to ask first which kind of chart the user wants.

A patent claim chart maps claim limitations element by element. It serves patent contentions, IPR petitions or responses, and FTO charts, so it fits the blender problem.

A civil element chart maps the elements of a cause of action or affirmative defense against the evidence. It serves complaint plausibility checks, discovery planning, MSJ (summary judgment motion) prep and order-of-proof outlines, so it fits the distributor case.